# One endpoint, three routes: updating a telemetry destination

A telemetry destination in the Claude API is an OpenTelemetry target that belongs to an organization. It consists of an OTLP/HTTP endpoint, the request headers sent with each delivery, settings for what the exported spans contain, and the workspaces that it covers. The Update a Telemetry Destination endpoint, `POST /v1/organizations/telemetry_destinations/{destination_id}`, changes its settings, state or workspace scope. The destination ID has the form `tdst_...`.

Besides the direct Claude API at `https://api.anthropic.com`, the endpoint is reachable through Claude Platform on AWS and through Google Cloud (Anthropic managed). Each route has its own base URL and its own way of authenticating.

On Claude Platform on AWS, the AWS region is built into the hostname, and the API path follows it directly:

```
https://aws-external-anthropic.$AWS_REGION.api.aws/v1/organizations/telemetry_destinations/$DESTINATION_ID
```

On Google Cloud (Anthropic managed), the hostname is `claude.googleapis.com`. The path names the Google Cloud project and the location `global`, and the Claude API path is appended after `claudeOrganization/invoke`:

```
https://claude.googleapis.com/v1/projects/$ANTHROPIC_GOOGLE_CLOUD_PROJECT/locations/global/claudeOrganization/invoke/v1/organizations/telemetry_destinations/$DESTINATION_ID
```

Both URLs end with the same `/v1/organizations/telemetry_destinations/$DESTINATION_ID` path. The Google Cloud URL contains `/v1/` twice, once before `projects` and once after `invoke`.

Two headers look the same in a curl request on all three routes: `Content-Type: application/json` and `anthropic-version: 2026-10-21`. Credentials differ. The direct request sends an Anthropic API key as a bearer token, the AWS request is signed with AWS SigV4, and the Google Cloud request sends a bearer token obtained from `gcloud`. Whichever route is used, the JSON body has to contain at least one field.